**Migration note: what happens to firewall rules when Claude requests move to a cloud platform**

A team that calls the Claude API directly from a network with restricted outgoing traffic allows three destinations, which are Anthropic's inbound addresses: `160.79.104.0/23` and `153.61.224.0/22` for IPv4, and `2607:6bc0::/48` for IPv6. After a move to either of the two platforms below, API requests go to the cloud provider's endpoint, and those three ranges no longer describe where the requests are sent.

| Platform | Where API requests go |
|---|---|
| Claude Platform on AWS | `aws-external-anthropic.{region}.api.aws` |
| Claude Models on Google Cloud (Anthropic managed) | `claude.googleapis.com` |

**Moving to Claude Platform on AWS.** Substitute the AWS region of your workspace for `{region}` in the hostname. The name resolves to AWS IP address ranges, so an egress rule built only from Anthropic's inbound list won't let these requests through.

**Moving to Claude Models on Google Cloud (Anthropic managed).** Your client talks to Google Cloud's gateway at `claude.googleapis.com`, and the gateway forwards each request to Anthropic. The destination that your network has to reach is the gateway.

**Rules worth keeping.** The inbound ranges also serve Claude Console and claude.ai, including Team and Enterprise plans. If people on the network still use those products, leave the three entries in place.

**Traffic arriving at your systems.** The move affects the opposite direction too. On Claude Platform on AWS, OpenTelemetry trace deliveries don't originate from Anthropic's listed outbound ranges; they come from other addresses, which can change. More generally, some calls on Claude Platform on AWS and on some other clouds and regions come from unlisted addresses that can also change, so a source allowlist of Anthropic's fixed ranges won't match all of them.